**Four Tools Compared: How the Microsoft Dataverse Plugin Divides Its Work**

The Microsoft Dataverse plugin, which links coding agents to Microsoft Dataverse, rests on four tools. Its listing in the Claude plugin marketplace says that the agent picks among them automatically for each task, so the user does not make the choice by hand. In the table, MCP stands for Model Context Protocol, SDK for software development kit, and CLI for command-line interface.

| Tool | Work the listing assigns to it |
|---|---|
| Official Dataverse MCP server | Straightforward reads and writes |
| Python SDK | High-volume operations and analytics |
| Dataverse CLI | Data-plane commands and MCP proxying |
| PAC CLI | Solution and tenant operations |

The first two rows contrast simple reads and writes with high-volume and analytic work. The two command-line tools differ in subject: the Dataverse CLI handles data-plane commands, while solutions and the tenant belong to the PAC CLI.

Two of the tools are named in the plugin's one-time setup. After installing the plugin, a user prompts the agent to "Connect to Dataverse". That setup installs the Dataverse CLI and registers the MCP server, and it also manages authentication. From then on, the user states goals in plain English.

Alongside the tools, the plugin supplies specialized agent skills. The listing credits these skills with orchestrating schema authoring, record creation and updates (CRUD), bulk data import, advanced queries and analytics, solution lifecycle management, environment administration, and security and access controls.